Effort, a Claude API parameter, governs three things on Claude Fable 5.2 (model ID `claude-fable-5-2`): thinking depth, latency, and cost. Its default for this model on the Claude API is `high`. The guidance is to pick a level for each workload. Because adaptive thinking, the mode in which the model decides how much to think, is always on for Claude Fable 5.2, effort is the means of steering that thinking.